**Keeping a plugin in a separate private repository**

A Claude Team or Enterprise marketplace can sync a plugin from another private repository only under narrow conditions. On github.com, both repositories need the same owner. A personal-account marketplace added on or after December 10, 2026 goes further and skips private github.com plugins located outside its own repository. On the organization's GitHub Enterprise host, its GitHub Enterprise App must be installed on the repository. On GitLab, only `url` or `git-subdir` entries work, on the same host as the marketplace and, for gitlab.com, under the same top-level group or user namespace. Such `marketplace.json` entries are external plugin sources.